Without any coding background, the operations manager of a catering company has sketched an internal scheduling tool on paper. Hiring a developer is out of reach, so he wonders whether people like him really build working web apps just by describing them.

Lovable is one answer, according to Anthropic's article "Building AI agents for startups" from November 2025. It said Lovable enabled both non-engineers and developers to build production-ready web applications 20x faster than traditional coding through natural conversation with Claude. The article reported that Lovable reached $40M ARR (annual recurring revenue) in under six months and served over one million active users monthly, who create everything from SaaS products to internal tools without writing code. Anthropic lists Lovable as an example of accelerating product development cycles.